**Q: I think my Claude API key may have leaked, but I'm not certain. Should I wait and watch, or kill it? And how?**

Revoke it immediately. Suspicion is enough, since anyone holding a working key can incur charges on your account. To remove it:

1. Log in to your Claude Console account.
2. Go to the API keys page at platform.claude.com/settings/keys.
3. Find the key in question and click the menu next to it, shown as three horizontal dots.
4. Select "Delete API key."

Anthropic recommends taking these steps as soon as you suspect that a Claude API key may be compromised.